**We're a Go shop. Is the SDK worker for self-hosted Claude Managed Agents a Python-only thing, and why pick it over the CLI?**

Go is covered: SDK workers for this beta feature exist in Python, TypeScript, and Go. They support always-on polling, webhook triggering on `session.status_run_started`, a fresh sandbox per session, custom tools, and memory stores with configurable sync.

Three needs point to an SDK worker rather than the `ant` CLI worker. The first is custom tools, which the CLI doesn't support. The second is webhook triggering, which the CLI also lacks. The third is control over memory store sync, since the CLI uses the default sync settings. Always-on polling and sandbox per session are available either way, so those two alone don't decide it.